"Could not save" is how a solar installer's site-survey agent ends some of its jobs, and the roof measurements are missing the next day. The logs show two failing targets: a new folder the agent tried to create directly in `/mnt/memory/`, and a file inside the folder of wiring standards.

These are two rules of memory stores, the beta Claude Managed Agents feature that mounts persistent documents as directories in a cloud session's sandbox on the Claude API.

First, the sandbox mounts the parent directory `/mnt/memory/` read-only, so a write fails unless its path lies under an attached store's mount path. Second, `access` is enforced by the filesystem, and a store attached as `read_only`, like the wiring standards, rejects writes.

The measurements belong under the `mount_path` of a store attached with `read_write` access.